Limited access to models and capabilities is part of Legacy Zero Data Retention (Legacy ZDR), along with the absence of automated safety monitoring. An organization that wants Claude's most capable models instead, and that must hold its Sealed Safety Data, the encrypted prompts, responses, and model reasoning, in its own cloud account, has a different option if it is eligible. That option comes with automated safety monitoring operated by Anthropic. It is the beta called Enterprise Frontier Safeguards (EFS).